**Style sheet: typed identifiers for async tools, starting from Go and Java**

Our Go and Java services let `claude-opus-5-6` start database migrations through the Claude Messages API. A migration takes minutes, so its tool is async: the first `tool_result` says that the call is running, and a later one reports the outcome. These are the spellings that we use.

**Client.** Configure 10 retries so that a brief overload doesn't end a loop with work in progress.

```go
anthropic.NewClient(option.WithMaxRetries(10))
```
```java
AnthropicOkHttpClient.builder().fromEnv().maxRetries(10).build()
```

A Rust service resembles Java here: `anthropic::ClientBuilder::from_env().max_retries(10).build()?`.

**Wait tool.** The model calls this tool when it has nothing else to do or say until a result comes, and it must be declared in `tools`. Both SDKs wrap it in a union variant.

```go
{OfWaitTool20261101: &anthropic.WaitTool20261101Param{MaxWaitSeconds: anthropic.Int(600)}}
```
```java
ToolUnion.ofWaitTool20261101(WaitTool20261101.builder().maxWaitSeconds(600L).build())
```

Write the Java seconds as a long, with the `L`.

**Running status.** Go assigns `Status: anthropic.ToolResultBlockParamStatusRunning` on an `anthropic.ToolResultBlockParam`. Java calls `.status(ToolResultBlockParam.Status.RUNNING)` on `ToolResultBlockParam.builder()`.

Two neighbouring SDKs look similar enough to cause slips when reading other teams' code. C# has a dot before `Running` where Go has none: `Status = ToolResultBlockParamStatus.Running` on a `ToolResultBlockParam`. PHP shares Java's capitals and passes `status: Status::RUNNING` as a named argument of `ToolResultBlockParam::with(...)`, taking `Status` from `Anthropic\Messages\ToolResultBlockParam\Status`. In every language, a block with a status can't also carry `is_error`.